Half a sprint was set aside at a theater-ticketing company for rewriting how sessions get their saved notes, because the seating assistant is leaving Anthropic's cloud environment for the company's own machines.

The rewrite isn't needed. In Claude Managed Agents (beta), a session on a self-hosted environment attaches memory stores, the stores that keep an agent's memories, the same way a cloud session does. The stores go in `resources` at session creation (`Resources` in the C# and Go SDKs), and one session takes at most 8 of them.

The part that moves is the file handling. Anthropic's infrastructure no longer puts the store in the sandbox. The company's worker, the process that claims sessions on its machines, downloads each store and syncs the agent's changes back. The reserved time is better spent on that host: a worker that mounts memory stores, a POSIX filesystem, and a writable `/mnt/memory`.